Claude Platform's tool search tool is built for tool sets that are big or getting bigger. Claude searches the catalog and loads only the definitions that a request needs. Meeting a single condition from this list justifies using it on the Claude API:

- 10 or more tools are available.
- Tool definitions take more than 10k tokens.
- Tool selection becomes less accurate as tools are added.
- Multiple MCP servers are aggregated (200+ tools).
- The tool library keeps growing over time.

The conditions are alternatives, so an application does not have to meet several of them.